**Checklist for cleaning up messy Claude Platform workspaces**

*Ours are called things like "test2" and "new one", with no limits, and nobody knows who has access. What does good practice look like?*

Five habits cover it:

1. **Plan before creating.** Decide the structure around billing, access control and usage tracking needs.
2. **Name by purpose.** "Production - Customer Chatbot" or "Dev - Internal Tools" tells a reader what a workspace is for.
3. **Set limits.** Spend limits and rate limits prevent unexpected costs and share resources fairly. Unset workspace limits match the organization's limits.
4. **Audit access.** Review membership periodically so that only appropriate users remain.
5. **Monitor consumption.** The Usage and Cost Analytics API tracks usage at the workspace level.